**Allowed API paths**, a setting on an authorization server connection in Claude Tag's federated agent access, lists the paths that Claude's requests must fall under. Matching is strict in two ways. Capitalization must be the same, and `*` matches only a literal `*` character, so it doesn't work as a wildcard. A listed path of `/*` therefore doesn't cover `/graphql`, and a request outside the listed paths is refused with HTTP 403.